`CLAUDE_CODE_DISABLE_1M_CONTEXT=1` keeps Claude Code's assumed context window at 200K for a model ID that it doesn't recognize. The variable became relevant in Claude Code 2.1.323 (November 12, 2026), which raised that assumption from 200K to 1M. The `/autocompact` command is the other option, and it makes compaction happen earlier.

```bash
export CLAUDE_CODE_DISABLE_1M_CONTEXT=1
```

The release carried a warning for sessions on other vendors' models that have a smaller window. After such a session is full, it can fail on every turn until `/clear` is run, so the variable should be set before the session fills.